Four hundred and fifty questions about yellowing leaves and overwatering sit in the test file of a houseplant-care app built on the Claude API. Its developer wants to review the whole test setup and intends to read it all in one sitting, code and questions alike.

The eval health checklist for the Claude API separates these jobs. The harness (the scaffolding that runs the cases) and the grader (the scoring) are code, so they can be read from start to finish. The case set is too large for inline reading, and it gets three tiers:

1. A short script checks every case exhaustively.
2. A sample of twenty to fifty cases receives a close read.
3. For sets beyond a few hundred items, one isolated model call audits each case.

She reads the code fully, then starts with the script.